Session 2 of the Claude Cookbook "Memory & context management with Claude Sonnet 4.6" (published May 22, 2025) opens a new conversation in which Claude acts as a code reviewer and has the memory tool, a file-based store under `/memories` that persists between conversations. The code under review is an async Python API client that accumulated data in instance variables. Claude's fix removes that shared mutable state, so `fetch_all()` hands its results straight back to the caller:

```python
results = await asyncio.gather(*tasks)
return results
```